A turn that ends with the stop reason `refusal` can be taken over by a different model as a fallback. This is part of Resumable Messages, a beta feature of the Claude Messages API whose header is `resumption-2026-10-08`. Any tool calls in the refused response must be left unexecuted, and Anthropic's guidance on refusals and fallback with Resumable Messages describes the handover. In such a response, the `stop_details.resumption` field can report the type `available_on_other_model`, which is distinct from the plain `available` type.